**Q: Our repo maintainer wants a size figure before approving the eval from `/claude-api build-eval`. My runner and test inputs live in a separate folder. What do I count?**

Give the maintainer two figures. Count files and bytes under `.claude/hillclimb/<flow>/`, the eval's output directory, once without `traces/` (the transcripts) and once with it. To each count, add the runner and the input files from wherever they are stored, which in your case is that separate folder. The total without `traces/` is the size of the recommended commit, stated as "N files, ~X MB". The total with `traces/` is the size of the option that also commits transcripts, stated as "M files, ~Y MB".